TLS keys for a bike-share operator's private link to Claude have turned up in a public code repository. Three engineers start three different fixes at once, and the lead needs an order to follow.

MCP tunnels on Claude Platform (research preview), which connect Claude to MCP (Model Context Protocol) servers, have a six-step response for a suspected compromise of the tunnel token, TLS keys or proxy host:

1. Stop the tunnel stack.
2. Detach the upstream MCP servers, the ones behind the tunnel.
3. Archive the tunnel, which invalidates its token and detaches the domain.
4. Report the suspected compromise to Anthropic support.
5. Re-provision a fresh tunnel and rotate any OAuth tokens the affected MCP servers issued.
6. Review the proxy, cloudflared and MCP server logs before restoring service.

Claude Enterprise has its own steps for a compromised tunnel.